**Does an older Bedrock or Vertex account avoid the "bound to a different conversation" error?**

*Our Bedrock account has used Claude for a long time. A colleague says we're grandfathered out of the history check. True?*

Account age gives you no exemption. The history-editing check returns a 400 when the system prompt, tools or an earlier message changed after a thinking block was produced. On some models, such as Claude Opus 5.5 and Claude Fable 5.1, that 400 is possible but not guaranteed while `prefix_mismatch_behavior` is unset. On Bedrock and Vertex, this possible 400 applies to accounts and projects whose first Claude use there was on or after August 31, 2026. Those that started earlier might get it or might not. Plan for it either way, since the repair takes the same work on every account.